**Calling the Claude API from a Rust program**

A developer whose application is written in Rust and who needs to reach the Claude API can use a library that Anthropic itself develops and maintains. On crates.io that library is named `anthropic`, and its product name is the Anthropic SDK for Rust. Anthropic's ownership starts at version 0.1.0, which means the older 0.0.x releases under the same name are not Anthropic's work. The crate is currently pre-release software in public beta.